A graduate student writing about technology leadership in nonprofits wants to understand why some executives adopt new tools readily while others hesitate. William Bondurant, CTO of RAINN (the Rape, Abuse & Incest National Network), gave his own answer when Anthropic interviewed him about RAINN's use of Claude. He came up through America Online in the late nineties and early 2000s, moved to Amazon Web Services, and then built out the AI network for Facebook. Along the way he watched dial-up give way to broadband, on-premises systems move to virtualization and then to cloud, and AI arrive inside AWS and Facebook. Having lived through those shifts, he said, "By the time I came over to RAINN, I didn't need any convincing to implement AI."